The metrics-review skill, from Anthropic's product-management plugin, warns that a metric target has to account for the trend already under way. Its example is a metric that is improving at 5% per month, for which a 6% target is not ambitious. The skill also recommends setting targets at two levels of confidence: a "commit" target, which the team has high confidence of hitting, and a "stretch" target, which is ambitious.